A 3D-printing service runs its agent's slicing jobs on machines in its own workshop. After a move from the first-party Claude API to Claude Platform on AWS, the worker can no longer sign in, and the dashboard of pending work is empty.

Self-hosted sandboxes are in beta on Claude Platform on AWS, with three restrictions.

Authentication differs because Console environment keys don't work there. The worker authenticates with IAM/SigV4, or with an AWS-Console API key plus `AnthropicSelfHostedEnvironmentAccess`.

The dashboard fails because this list endpoint is not supported, although the other work endpoints are:

```
GET /v1/environments/{id}/work
```

The third restriction affects planning: sessions on self-hosted environments cannot attach memory stores on Claude Platform on AWS. The developer swaps the worker's credentials, removes the dashboard's call to the list endpoint and designs these sessions without a memory store.